**Reading the model's reasoning while debugging a prompt**

A developer tuning a prompt wants to see how the model thought about it, turns on adaptive thinking, and finds the thinking text empty. That result is the default in the Claude API for Sonnet 5+, Opus 4.7+, Mythos 5/5.1/5.2 and Fable 5/5.1/5.2, where display is omitted unless the request opts in. One extra key in the `thinking` object brings the text back, `display: "summarized"`:

```typescript
// empty thinking text on these models
thinking: { type: "adaptive" }

// thinking text returned
thinking: { type: "adaptive", display: "summarized" }
```